**Q: I like to clean up after myself. Should my Claude Code mod call `$.theme.clear()` automatically to remove just its own backdrop?**

No, because the call isn't limited to your mod. Each Claude Code session has one theme. A mod that calls `$.theme.set` replaces the session's backdrop, colors, message style, and sound. A mod that calls `$.theme.clear()` removes them, whichever mod set them. An automatic cleanup could therefore take away a backdrop or colors that came from a different mod.

Call `$.theme.clear()` only when the user asks for it, for example from a command they run:

```javascript
on('command.run', { command: 'plain' }, async ($) => {
  const cleared = await $.theme.clear()
  return { text: cleared.reason }
})
```

Both calls require Claude Code v2.1.319 or later.